**What the SDK automates and what stays in your code: custom tools in Claude Managed Agents (Go)**

A custom tool is one that the client application executes and whose result it returns to the session. The Go SDK offers a helper for this, the session tool runner, under `client.Beta.Sessions.Events`. It performs three tasks: it executes the custom tool calls that are allowed, sends their results to the session, and reconnects. Use it with the latest SDK, since an older runner can execute a call that was denied.

Two tasks lie outside its scope. It sends no tool confirmations, which are the allow or deny answers to a call paused with the permission `ask`, and it does not show the agent's messages. A program that uses the runner therefore also contains an event loop written by the developer, called `followSession` below. That function sends the `user.message`, displays the agent's messages and retains its `ask` branch. Executing the custom tool is removed from its duties, because the runner now owns that step.

A shared context ties the two parts together:

```go
runCtx, stop := context.WithCancel(ctx)
go func() {
    defer stop()
    followSession(runCtx)
}()
```

The same `runCtx` is handed to `NewToolRunner`. When `followSession` returns, the deferred `stop()` cancels that context and the runner stops with it. This places an obligation on the function: a dropped connection is no reason to return. It has to reconnect and keep following the session until the turn is over, or the runner halts partway through the turn.